Does the GitOps app need a new name after a breach? A fintech invoicing team manages its Claude-to-ledger link with Argo CD and would rather keep the Application it already has.

When replacing a compromised MCP tunnel in Claude Enterprise, the Application's name is safe to reuse because its stack is stopped. After the Owner creates the new tunnel and before installing, the engineer works in the Application:

1. Change `tunnel.id` and `tunnel.domain`, and point `tunnel.connectTokenSecret` at the new connect token's Secret.
2. Write down the current `setup.skip` value.
3. Set `setup.skip: false`.
4. After the first successful sync, put the recorded value back and restore automated sync, which was turned off before the old stack was stopped.

If the old tunnel's banner said "This is a beta tunnel," its Helm values aren't reused at all.